**My org webhook shows as disabled but `disabled_reason` is blank. Could that just mean someone on my side turned it off?**

Yes, that fits. On the `anthropic_beta_organization_webhook` resource of the Anthropic Terraform provider, `disabled_reason` is a read-only string that explains why Anthropic disabled the endpoint automatically. It is an empty string in two cases: when the endpoint is enabled, and when you disabled the endpoint yourself. An endpoint whose `state` is "disabled" and whose `disabled_reason` is empty matches the second case, while a filled-in value records the reason for an automatic disable by Anthropic.